Before an organization assesses risk, sets priorities, or makes changes in a move to post-quantum cryptography, it should know where it uses cryptography. That means taking an inventory that spans three areas: applications, infrastructure, and suppliers. This sequence, inventory first and then risk assessment, prioritization, and changes, is the recommendation of Anthropic's Michael Moore in "Seven security projects for defenders to start now" (December 18, 2026).